MCP tunnels connect Claude to MCP servers that sit inside an organization's private network. MCP stands for Model Context Protocol. Anthropic announced in its Claude changelog that MCP tunnels are now generally available on Claude Enterprise, which is the plan named for the feature.